# Briefing: identity and access in the Datadog API

**Basis.** This briefing summarizes the user, team and permission entries in the Datadog REST API reference of the `datadog-api` skill, which belongs to the datadog plugin in Anthropic's claude-tag-plugins repository.

**Key point.** Datadog requests carry an API key (`DD-API-KEY`) and, for nearly all endpoints in the reference, an application key (`DD-APPLICATION-KEY`). The application key takes on the role of whichever user created it, so what the key may do depends on that person's role.

**Looking up people.** `GET /api/v2/current_user` reports who owns the application key in use. A single user is fetched with `GET /api/v2/users/{id}`. The full list comes from `GET /api/v2/users`, which accepts `page[size]`, `page[number]`, `sort`, `filter` and `filter[status]`. Bracketed params need `curl -g`:

```bash
curl -g "${DD_API}/api/v2/users?page[size]=50" \
  -H "DD-API-KEY: ${DD_API_KEY}" \
  -H "DD-APPLICATION-KEY: ${DD_APP_KEY}"
```

**Looking up groups and roles.** Teams are listed at `GET /api/v2/team`, with the path in the singular. `GET /api/v2/team/{id}/memberships` returns a team's membership. The RBAC (role-based access control) roles come from `GET /api/v2/roles`.

**What goes wrong.** The reference gives three common reasons for a `403`. A read-only user may be attempting a change. An org-scoped key may be used in the wrong org. The key may also be missing an RBAC permission: `logs_read_data`, `monitors_write` or `incidents_read`.